An engineer on a grocery-delivery service keeps asking teammates which Anthropic key unlocks the organization's event history, and nobody has one. The service uses Claude Models on Google Cloud (Anthropic managed).

No such key is needed. These organizations use the Compliance API without creating a Compliance Access Key or an Admin API key. Someone with the `roles/claude.admin` IAM role opens the Claude Console from the Google Cloud console, goes to the Compliance page and turns on the **Compliance API** toggle, which starts activity recording.

The engineer then reads the Activity Feed, which holds the events, using Google Cloud credentials. Requests go to the base URL without the workspace, with this path appended:

```
/v1/compliance/activities
```

The form of the base URL matters here, since the Activity Feed request uses the version that leaves the workspace out.